Two days after sending a price for a batch of aluminum brackets, an estimator gets a short email from the buyer: "drop the anodize". He has to decide whether to open a fresh quote or edit the one he already sent.

In Anthropic's Claude for Manufacturing plugin, the `quote-build` skill settles this with the rule "A counter is not a new quote." A counter is a customer coming back on a quote with a request, such as "can you do better at 1,000?", "we need it two weeks earlier", or removing a finish. The skill tells Claude to revise the existing quote in place and preserve a change record, which is the log kept for each revision. The revision gets the next sequential number on the same quote, not a new reference, so the plant keeps a record of what was conceded.